A gym chain's marketing lead has a spreadsheet of member ratings for the new class-booking app and wants to know what to examine before reporting a score. For quantitative survey analysis, the synthesize-research skill in Anthropic's product-management plugin checks five things.

- **Response rate**: how representative the sample is, since low response rates may introduce bias.
- **Distribution**: the shape of the responses, not just the averages.
- **Segmentation**: responses broken down by user segment, because aggregates can mask important differences.
- **Statistical significance**: caution about drawing conclusions from small differences when samples are small.
- **Benchmark comparison**: how scores compare with industry benchmarks or previous surveys.

In his case, that means asking what share of members replied, seeing how the ratings spread, separating new members from long-time ones, going easy on small gaps at small branches, and setting the scores beside last year's survey.